Changing model providers worries a machine learning engineer, who expects to rebuild her data flow and rewrite every prompt. She looks for a company that has made such a move with long patient records. Elation Health did so with Clinical Insights, the chart summary feature of its primary care electronic health record, which Claude Haiku 4.5 now powers exclusively. CEO Kyna Fong said in Anthropic's customer story, "Claude delivers higher accuracy on chart-based evaluation tasks while operating at a fraction of the latency." On migration effort she said, "Claude's long‑context and instruction‑following performance was strong enough that we didn't need to re‑engineer our pipeline or extensively rewrite prompts." These are Fong's claims about Elation's own chart-based tasks and pipeline, and the engineer reads them as one company's experience.